A developer at a design agency is asked to build an internal Go service that looks after the add-ons her company keeps in its Anthropic organization: adding them, changing them, tracking their releases and retiring old ones. Before writing code, she wants to know where in the client those calls live.

In the Anthropic Go SDK, they sit under `client.Organization.Plugins`, which manages an organization's plugins. Five methods act on plugins themselves: `New` creates one, `Get` reads one, `Update` changes one, `List` returns a page of them and `Delete` removes one.

Three sub-resources hang below it. `client.Organization.Plugins.Versions` handles a plugin's versions, `client.Organization.Plugins.InstallationSettings` handles its installation settings, and `client.Organization.Plugins.Shares` lists its shares. Her first call can be a plain listing:

```go
page, err := client.Organization.Plugins.List(ctx, anthropic.OrganizationPluginListParams{})
```